A backend developer parses Claude's free-text description of each ad with string matching, and his rules need real booleans and numbers. The content moderation pipeline in the Claude Cookbook guide "Content policy enforcement with Claude" uses structured outputs for its extraction call, so the fields come back typed. In Python:

```python
response = _client().messages.create(
    model=EXTRACTOR_MODEL,
    system="You extract facts. You decide nothing about policy; report only what you observe.",
    messages=[{"role": "user", "content": [image_block, {"type": "text", "text": prompt}]}],
    output_config={"format": {"type": "json_schema",
        "schema": build_extraction_schema(schema, derived_fields)}},
)
```

`EXTRACTOR_MODEL` is a Sonnet model in this pipeline, and `image_block` carries the creative image. `build_extraction_schema` is the guide's own helper. The schema it produces is the extraction schema plus the ruleset's derived fields, meaning the fields that the model judges, so those arrive in the same response.